**Our QA engineer wants to run a heavy load test through our unpublished Linked billing app. Whose budget should we clear it with?**

Clear it with whoever pays for the organization your QA engineer links. Linked billing, part of the Claude Platform OAuth beta, lets your app bill Claude API requests to a linked organization, and testing uses real money. Anthropic charges a test user's organization for the requests that you bill to it, exactly as it would charge any customer.

There is also a limit to plan around. Each person who links while the app isn't live must set a monthly spend cap of $50 USD or less, so size the load test with that cap in mind.